Daniel, a solutions architect, reviews designs before his team builds them. He has seen plans fail because nobody wrote down how the AI client would connect, how it would sign in, or what it could support. He wants those points visible in any plan for Claude working with Zoom. The partner-built Zoom plugin in anthropics/knowledge-work-plugins addresses this in its design-mcp-workflow skill, which designs workflows where Claude or another MCP-capable client reaches Zoom through tool calls. The fifth and last step tells Claude: "Call out transport, auth, and client capability assumptions explicitly." The same skill lists ignoring client transport support and auth requirements among its common mistakes. A design that follows the step states all three kinds of assumption openly, which gives Daniel specific claims to check against his team's client.